**Command substitution output as an `rm` target in Claude Code**

A target made up only of command substitution output counts as a critical path in Claude Code when the `rm` is recursive. Critical paths are targets that Claude Code protects from `rm` and `rmdir`, and this form qualifies because the target can't be checked before the command runs. An example:

```bash
rm -rf "$(pwd)"
```

The rewrite takes two steps. Run the substitution on its own first, then remove the literal paths that it prints. The permission prompt gives Claude the same instruction.